Server-side fallback, the Claude API beta behind the `fallbacks` field, passes some request state to the fallback model and not other state. Prompt caches belong to one model, so the fallback model doesn't read the first model's cache. With preserved thinking, it answers without the thinking blocks that it can't read. Each attempt uses the request's `service_tier`. Compaction and context editing carry over, but a declined summary doesn't fall back.